Used to REST services where edits travel as `PUT` or `PATCH`, a developer at a furniture-restoration workshop drafts a small client for changing and retiring the logins Claude uses. He needs the right verbs before he tests it.

In the Claude Tag API (beta, Claude Enterprise organizations only), an update is a `POST` to the credential's own URL, and removal is a `DELETE` to that same URL:

```
POST   https://api.anthropic.com/v1/organizations/claude_tag/bundles/{bundle_id}/credentials/{credential_id}
DELETE https://api.anthropic.com/v1/organizations/claude_tag/bundles/{bundle_id}/credentials/{credential_id}
```

The `POST` answers with the updated credential. The `DELETE` answers with the removed credential's ID in `bundle_credential_id`, which the client can log as confirmation. Here `{bundle_id}` is the Bundle that holds the credential. Both calls need an Enterprise Admin API key and the Claude Tag API headers.